**We run Office agents on Amazon Bedrock and never see file upload spans. Is our collector dropping them?**

Your collector isn't the cause. The `file.upload` span appears only when users sign in with a Claude.ai account. File upload isn't available on direct-provider deployments, meaning Amazon Bedrock, Google Vertex AI, or a gateway, so those deployments have no uploads to record and send no such spans to a custom OpenTelemetry collector.

In a Claude Enterprise organization where users sign in with Claude.ai accounts, Office agents emit one `file.upload` span for each individual file uploaded. Its SpanKind is CLIENT, and it is a child of `agent.query`, the root span for the user turn. A turn with three uploaded files therefore has three of these spans.